Which value applies when a custom `fetch` option is set on an Anthropic TypeScript SDK client and set again on one of its requests? The request's value does, since options given for a request take precedence over those given at client creation. A client can therefore carry common `RequestInit` settings while an individual call changes them for itself, with no need to override the `fetch` function. In both places the object is named `fetchOptions`.